**I turned on prompt caching for Claude Opus 5 to save money, yet some tokens are billed above $5 per million. Did I break something?**

Probably not; those are likely cache writes. Putting content into the prompt cache costs more than ordinary input on Claude Opus 5, and the rate depends on the cache duration. A 5-minute cache write is $6.25 per million tokens (MTok), and a 1-hour cache write is $10 / MTok, against a base input price of $5 / MTok. The 1-hour write is therefore double the base rate. The savings arrive on the read side, where Claude Opus 5 charges $0.50 / MTok. Cache read prices differ on other Claude models.